**The example runner image works as is. Can I leave it running as root behind the Agent Proxy?**

No. The example image does run as root, so add a user. Behind Claude Code's self-hosted Agent Proxy (public beta), sessions run as the runner's user, which must be non-root, without capabilities or any means of gaining privileges. It gets no `sudo` rights or extra groups, but it does need a home folder and a writable `--base-dir`.

On a Linux VM, create the user and the base folder:

```bash
sudo useradd --create-home --user-group --shell /usr/sbin/nologin claude
sudo install -d -o claude -g claude /workspace
```

For Docker, launch the container with `--cap-drop ALL --security-opt no-new-privileges`.